To keep an agent update from overwriting a concurrent change, a developer includes the agent's current version number in the request, and a 409 comes back if that number does not match. Leaving the number out removes the guard: the change goes through regardless and the latest write prevails. The number begins at 1, rises whenever an update actually alters the config, and stays put for a no-op, all under one agent ID. This is the `version` value on a Claude Managed Agents agent.